**Building a live UI that streams both JSON output and strict tool arguments from Claude Opus 4.8. Which streaming docs describe my model?**

Four places that look relevant were written only for models later than Claude 5.5, so they don't describe Claude Opus 4.8:

- Streaming structured outputs
- Streaming strict tool calls, in the strict tool use guide
- The notes on strict tool inputs in Streaming messages
- The notes on strict tool inputs in Fine-grained tool streaming

One difference matters for your UI: on Claude Opus 4.8, Claude Mythos Preview and other models numbered 5.5 or lower, structured outputs stream in smaller pieces than on later models. The strict tool use warning about when to run tool calls still applies, because it covers all models.